**Q: What's the overall outline of a protocol written from the FDA-Clinical-Protocol-Template.md file in Anthropic's anthropics/healthcare repo?**

That template belongs to the clinical-trial-protocol skill. Its table of contents opens with an unnumbered Statement of Compliance, and the first nine numbered sections follow:

1. Protocol Summary
2. Introduction
3. Objectives and Endpoints
4. Study Design
5. Study Population
6. Study Intervention
7. Study Intervention Discontinuation and Participant Discontinuation/Withdrawal
8. Study Assessments and Procedures
9. Statistical Considerations

Section 10, Supporting Documentation and Operational Considerations, and Section 11, References, close the outline. The template's preface asks writers to incorporate all sections in the same order, and to include any that do not apply to the trial while indicating that they are not applicable.